**Question:** I assumed `max_tokens` on the advisor tool is a blind cutoff that just chops the output. Does the advisor actually know about the limit?

**Answer:** It does. For the `advisor_20260301` tool in Claude's beta Messages API, setting `max_tokens` (minimum 1024) also makes the API pass the advisor its remaining-token budget, so the advisor shapes its output toward the cap.

```json
{
  "type": "advisor_20260301",
  "name": "advisor",
  "model": "<model ID>",
  "max_tokens": 2048
}
```

Leaving `max_tokens` out changes both parts: the advisor model's default output cap applies, and the API passes no budget. The advisor can still hit a cap you set, in which case the `advisor_result` or `advisor_redacted_result` block carries `stop_reason='max_tokens'`.